The pane in which Claude edits Google Docs, Sheets, and Slides live needs a Google session in order to show a file. Claude on the web uses the Google account that is already signed in to the browser. Claude Desktop asks the user to sign in to Google in the pane. If the account in the pane differs from the account connected to Claude, Claude tells the user and offers to switch.